**`acc.Accumulate(event)` runs for every stream event (Anthropic Go SDK, beta)**

`Accumulate` is the method that feeds an `anthropic.BetaManagedAgentsEventAccumulator`, the helper that assembles live preview deltas for Claude Managed Agents. It is called on every event of the session's stream, not only on `event_delta` events. In a Go loop, that puts the call directly after `stream.Current()`, ahead of any branching on the kind of event.

```go
var acc anthropic.BetaManagedAgentsEventAccumulator
for stream.Next() {
    event := stream.Current()
    acc.Accumulate(event) // every event, whatever its type
    // handle the event here
}
if err := stream.Err(); err != nil {
    panic(err)
}
```